The two Human Review save errors in Enterprise Frontier Safeguards (EFS, beta) leave a workspace unchanged. One says EFS needs Anthropic Human Review off, and the other says Anthropic doesn't offer Human Review of data in your own storage. Either can appear in the Claude Console when you save a workspace with a customer-owned Amazon S3 bucket. Check two causes first: a missing Anthropic approval to turn Human Review off, and an organization policy that requires it. With both ruled out, reload the page and save again. Take a repeat of the error to your Anthropic account team.